"Anthropic managed," in Claude Models on Google Cloud (Anthropic managed), tells you who operates the service: Anthropic runs the Claude API behind it. The other half of the name tells you how you get to it, which is through your own Google Cloud project. Google Cloud takes care of access control and of billing. It is one of two Claude offerings on Google Cloud, so confirm which of the two your team uses before you follow setup instructions.